Three weeks into her first job, Aisha types `/autofix-pr` in Claude Code from her local repository. No session starts. She gets this instead:

```text
GitHub isn't connected to your Claude account, so this repository can't be cloned in the cloud. Run /web-setup to connect with your GitHub CLI login, or connect on the web at https://claude.ai/connect-github
```

The command starts a cloud session, and the repository has to be cloned in the cloud. Claude Code refuses the launch in two cases: no GitHub account is connected to the Claude account, or a connection existed and has expired. Aisha never connected one, so the first case is hers; a colleague who connected months ago could see the same text after expiry. `/autofix-pr` is one example, and the refusal applies to cloud sessions started from a local repository.